**Shipping subagents without depending on the filesystem**

A Claude Agent SDK application distributed as code is best served by keeping its subagent definitions in that code, so that nothing hinges on definition files being present on disk. In Python this is done by creating `AgentDefinition` objects and passing them through the `agents=` parameter on `ClaudeAgentOptions`. Someone working interactively in the Claude Code CLI may meet the other approach, in which subagents are written as Markdown files. Those files sit in the `.claude/agents/` directory and follow the pattern `.claude/agents/*.md`.